Running the unchanged baseline of a Claude-powered app through its eval several times sometimes gives very different scores. Under that condition, a variant that comes out ahead during hill-climbing may simply have drawn a good run. Two remedies exist: repeat the eval more times, or move to a slice whose results are steadier. The property being sought is low run-to-run variance at small rep counts, part of picking the eval with the most signal per token.